**Google Cloud's "Anthropic Claude models on Agent Platform" page as an availability check**

The Anthropic Claude models on Agent Platform page in Google Cloud's documentation shows which Claude models a region offers. It matters because Claude Models on Google Cloud (Google managed) has a different model lineup in different regions. Model Garden, also from Google Cloud, answers the same question: searching it for "Claude" is the alternative way to check a region's models.